Marcus manages a newsroom's tools. Reporters want a quick transcript of a short interview clip while they wait, and the archive desk wants years of long recordings turned into text. He asks whether one service can handle both jobs.

Zoom Scribe has two processing modes, as described by the Scribe skill in the partner-built Zoom plugin. Fast mode uses `POST /transcribe` and returns immediate synchronous JSON, meaning the result comes back in the same request. It is best for one short file and interactive UX, which fits the reporters.

Batch mode uses `POST /jobs`, followed by status checks or a webhook, and it returns results asynchronously. The skill lists it as best for archives, long media and many files, so Marcus would route the archive desk's recordings there.